Priya runs billing for a small agency that builds support agents for several clients. Her script reads the cost of each run, but to check that figure against the right price list she has been guessing which model and which provider it came from.

Her agents run on the Claude Agent SDK for TypeScript, and version 0.3.218 addressed this. That release added `canonicalModel` and `provider` to each `modelUsage` entry in result messages, so that downstream billing can look up the correct rate table for `costUSD`. Priya can read both fields from each entry and use them as the lookup key for her rate tables. `modelUsage` is also the right place to read from: version 0.3.223 documented it as cumulative, covering all query-pipeline calls, and as the field for cost accounting, whereas `usage` is main-loop-only and per-turn.